**Q: I assumed the research feature in the Common Room plugin for Claude only looks up companies, not individual people. Am I wrong?**

That assumption is mistaken. The feature is called Account & Contact Research, and the plugin's listing in the Claude marketplace says it can look up any account or any contact. For either kind of lookup, the listing describes a picture built from buying signals, activity history, scores, and CRM data, meaning records from a customer relationship management system. It also includes enrichment from two named sources, RoomieAI and Spark. A single person is therefore as valid a subject for the Common Room plugin's research as a whole company.